A quality engineer has watched code reviewers simply agree with whoever commented first, and she wants the checks in her team's language migration to be independent. In the gap inventory step of Anthropic's Claude Code Migration Kit, which builds a table of proposed translations for cases the rulebook doesn't cover, two skeptic reviewers attack the entries. The entries are batched by file or struct. The reviewers work in parallel and in separate contexts, neither seeing the other's verdict, and each must cite the line that justifies its call. They run on the `[reviewer model]` named in the Model plan signed off at the feasibility gate. If they inherit the session default model instead, that counts as a deviation, and the prompt requires it to be logged.